**Who should be updating our agent on Claude Managed Agents: the PHP app or the `ant` command line?**

The command line. Managed Agents work divides into two parts. The control plane is creating and updating agents and environments, and the `ant` CLI owns it, ideally by syncing version-controlled definition files with `ant apply`. The data plane is running sessions, and your own code owns that: it calls `$client->beta->sessions->create` with the agent ID that you stored earlier.

An update to an agent is control-plane work, so it goes through the CLI. The PHP SDK can still create agents and environments when you must provision programmatically, in which case the create call sits in setup and stays out of the request path.